Halfway through upgrading a 3D-printing farm's assistant, a developer reaches the failure path. Print jobs now get an immediate "still running" reply and a later result, but jams are reported through an SDK helper that flags the result as an error automatically. She plans to add a status to whatever the helper returns.

That combination isn't allowed. On the Claude Messages API, a `tool_result` block can't have both `status` and `is_error`. With async tools, where a slow call is answered with `status: "running"` and completed by a later `tool_result` for the same call, the rule is to skip any helper that sets `is_error` and build the block by hand. The Rust SDK's `error_result()` is one such helper. A jam becomes a block with `status: "failed"`:

```json
{
  "type": "tool_result",
  "tool_use_id": "<id of the print call>",
  "content": "Job 14: filament jam.",
  "status": "failed"
}
```